**Out of credits: when Claude Code's retries end**

An out-of-credits `429` arriving without either the `anthropic-ratelimit-unified-overage-status` or the `anthropic-ratelimit-unified-representative-claim` header is the response that marks usage credits as exhausted. Claude Code v2.1.239 and later gives up on a request outside fast mode at that point, even in a CI job set up to outlast capacity errors. The setting that this case overrides is the `CLAUDE_CODE_RETRY_WATCHDOG` environment variable, which otherwise retries `429` and `529` capacity errors beyond `CLAUDE_CODE_MAX_RETRIES`.